**How to trace the Zoom plugin's Probe SDK material to its origin**

Anthropic's `knowledge-work-plugins` repository includes a partner-built Zoom plugin for Claude, which helps choose the right Zoom surface, shape implementations, debug failures and route users to the right Zoom references. Its `probe-sdk` skill deals with Zoom's Probe SDK, and a file titled "Probe SDK Source Map" lists crawled Zoom documentation along with an external validation source. These steps show how to read it.

1. Open `skills/probe-sdk/references/source-map.md` inside `partner-built/zoom-plugin`.

2. Begin with the list headed "Crawled Docs (local raw-docs)". Its five entries are crawled copies of Zoom pages, each given as a path that starts with `tools/zoom-crawler/raw-docs/`.

3. For the introductory material, look at the single entry from developers.zoom.us. It is the Probe SDK get-started page, whose path ends in `developers.zoom.us/docs/probe-sdk/get-started.md`.

4. For reference material, turn to the four entries crawled from marketplacefront.zoom.us. They share the folder `marketplacefront.zoom.us/sdk/probe/` and are named `index.md`, `Prober.md`, `Reporter.md` and `global.md`. Note the capitalization: Prober and Reporter begin with capital letters, while index and global do not.

5. To see what the skill names for outside checking, read the last heading, "External Validation Source". The only item under it is `zoom/probesdk-web`.

As an example, a reader looking for the Reporter page would find it in the marketplacefront.zoom.us group rather than under developers.zoom.us, at this full path:

```
tools/zoom-crawler/raw-docs/marketplacefront.zoom.us/sdk/probe/Reporter.md
```

The Prober page sits in the same folder as `Prober.md`, while `zoom/probesdk-web` appears separately as the map's external validation source.